**Records of files that Claude exchanges with apps on Enterprise**

Files that Claude sends to a connected app usually leave a record, while files it saves from an app might leave none. The record is therefore not a guaranteed complete account of the beta file transfers feature in either direction. It exists on Claude Enterprise plans that have enabled the Compliance API, and it appears in that API's activity feed.